**Forty seconds into a held `wait`, my user asks an unrelated question. The data import is still going. How do I assemble the next message?**

Stop holding. With async tools on the Claude API, send one `user` message with the answer to the wait call and any late results, and put the user's own text last. Since the import stays running, Anthropic recommends appending a space and a fixed instruction to the answer's `content`:

```json
{
  "type": "tool_result",
  "tool_use_id": "toolu_02",
  "content": "No news. The wait ended after 40 seconds. If a message from the user follows that you have not answered and it needs a tool call, make that call now. Otherwise write your reply in a response with no call, even if you can only say that the work is still running. Do not call wait in that response."
}
```

The appended part starts at "If a message".